**Pointing a marketplace entry at a folder in the same repository**

Suppose a maintainer keeps a Claude Code plugin in `<root>/plugins/formatter` and the marketplace file in `<root>/.claude-plugin/marketplace.json`. The entry needs no step upward out of `.claude-plugin/`, because paths are counted from `<root>`, the folder holding `.claude-plugin/`. Claude Code calls that folder the marketplace root.

```json
{ "name": "formatter", "source": "./plugins/formatter" }
```

A `source` written as a plain path string like this one is a relative path plugin source.